**Worked example: from a 50-cent cap to an accepted update**

Rounding and overshoot both shape the number needed to resume a Claude Managed Agents (beta) session. Say the cap was `"50"` cents and the session paused reporting `"53"`. Sending `"51"` fails with a 400 error because the final request already carried consumption beyond it. Sending `"53"` can fail too: the report is rounded to whole cents, and the exact cost used by the check may be slightly higher. A safe choice is `"54"` or more, that is, `usage.list_cost` plus at least a cent, as the new `max_list_cost`.